Claude doesn't need a tool's exact name to find it with the regex variant of the Claude API's tool search tool. On models that support tool search, `claude-sonnet-5-5` among them, the patterns are broad, for example `".*weather.*"`. Such a pattern matches a tool when the word occurs somewhere in its searchable text. Developers can make deferred tools, which load only on discovery, easier to find by including the ordinary words for a task as keywords in each tool's description.